An Owner who funds a usage balance for Claude's work in Slack may not want Claude Tag to be able to consume all of it in one billing period. Team and Enterprise organizations control this with a ceiling on how much Claude Tag can draw from the balance per billing period, and that ceiling is the spend limit. Channel, thread, and group DM work is what draws on the balance. One-to-one DMs sent by members with a connected Claude account fall outside the organization's limit.